A developer at an events agency is adding a status light to the dashboard for his note-taking bot. He wants it to show whether the bot is still dialing in, sitting in the call, held up by an absent organizer, or finished.

`GetMeetingStatus()` on `IMeetingService`, in the Zoom Meeting SDK for Windows, returns a `MeetingStatus`. The Zoom plugin's Windows reference in Anthropic's knowledge-work-plugins repository lists eight values. `MEETING_STATUS_IDLE` means there is no meeting. `MEETING_STATUS_CONNECTING`, `MEETING_STATUS_RECONNECTING` and `MEETING_STATUS_DISCONNECTING` describe a connection being made, restored or closed. `MEETING_STATUS_WAITINGFORHOST` means waiting for the host, and `MEETING_STATUS_INMEETING` means in the meeting. `MEETING_STATUS_ENDED` marks a meeting that has ended, while `MEETING_STATUS_FAILED` marks a failure.

One value matters beyond the dashboard: when video subscription fails, the reference's first check is that the app is in `MEETING_STATUS_INMEETING`.